What is the least an operator has to write to make an unfamiliar model usable? A developer at a pet-sitting marketplace is asking that about `sitter-match`, an ID that resembles nothing in the catalog of a self-hosted Claude Managed Agents server.

An entry in `models.settings` adds it. For an added model, `fast_supported` is required; it states whether the model accepts `speed: "fast"`. The field `max_tokens`, the value used for each model call, defaults to `64000` and can't exceed the model's output limit, so a model with a smaller limit needs a smaller number:

```yaml
models:
  settings:
    sitter-match:
      fast_supported: false
      max_tokens: 16000
```

There is one exception. When the new ID is a known model's ID followed by a hyphen and more text, neither the `fast_supported` requirement nor the `64000` default applies.